**The `google-managed-data-controls-2026-09-01` beta header value**

`google-managed-data-controls-2026-09-01` is the value that Anthropic's sample request places in the `anthropic-beta` header when it calls Update Google-Managed Project Data Controls, a beta endpoint of the Claude API. In curl, the header is written as:

```bash
-H 'anthropic-beta: google-managed-data-controls-2026-09-01'
```

The endpoint, `POST /v1/organizations/providers/google/projects/{project_number}/data_controls`, turns a Google Cloud project's encryption key and storage controls on or off or changes a region's key or bucket. It works for projects that the organization has proved it owns.